For resources in a Python MCP server that need cleanup, such as an HTTP client, the recommended form is an async context manager: `async with httpx.AsyncClient() as client:`. For failures, the recommendation is a specific exception type like `httpx.HTTPStatusError` over generic `Exception`. For file layout, imports fall into three groups (standard library, third-party, local), and constants sit at module level in UPPER_CASE, like `API_BASE_URL`. All four conventions are among the "Python-Specific Best Practices" of Anthropic's mcp-builder skill.